One `except anthropic.APIError` guards the streaming loop of a Python command-line coding helper, yet the program crashed when its user's laptop lost its connection halfway through an answer. In the Claude Python SDK, `APIError` covers error responses, error events in a stream, client timeouts, and connection failures before a response arrives. It does not cover a connection that drops or stalls in mid-stream. That failure is raised as `httpx2.TransportError`; `httpx2` is the SDK's HTTP library.

The helper needs a second clause:

```python
import anthropic
import httpx2

try:
    print_streamed_answer()  # reads a Claude stream
except anthropic.APIError:
    print("The request failed.")
except httpx2.TransportError:
    print("The connection broke partway through.")
```

With both in place, a broken stream prints a message and no longer ends the program.